**I'm an Owner on our Claude Enterprise plan. How do I get the company-wide search project going, and which tools must I hook up?**

To set up enterprise search (Team and Enterprise plans), click "Ask Your Org" in the menu on the left of the screen, then click "Set up for your org". The alternative button, "Disable", turns the project off for your team. You'll then be prompted to connect tools through connectors, the integrations that link Claude to your work apps. Two categories are mandatory: you need a connector for Documents and one for Chat. Email is recommended but can be skipped. Note that only enabled connectors will be available inside the enterprise search project.